**Anthropic Sandbox Runtime (srt): filesystem enforcement on macOS, Linux and Windows compared**

Anthropic Sandbox Runtime (srt) restricts what a process can read and write at the operating-system level. The same four settings, `allowRead`, `denyRead`, `allowWrite` and `denyWrite`, are enforced by a different mechanism on each platform.

| Platform | Mechanism |
|---|---|
| macOS | `sandbox-exec` with dynamically generated Seatbelt profiles that specify the allowed read and write paths |
| Linux | `bubblewrap` with bind mounts that mark directories read-only or read-write according to the configuration |
| Windows | Additive `(OI)(CI)` explicit ACEs (access control entries) for the `srt-sandbox` SID (security identifier), written onto the configured paths |

The Windows entries map directly onto the settings. Paths in `allowRead` and `allowWrite` receive an ALLOW entry, paths in `denyRead` and `denyWrite` receive a DENY entry, and `reset()` removes them.

Two behaviours carry platform conditions.

*A write deny at or above a write allow.* On Linux and Windows, `denyWrite` wins even when its entry sits at or above the `allowWrite` entry. With `allowWrite: ["/", "/work"]` and `denyWrite: ["/"]`, `/work` stays read-only rather than becoming writable. When debug logging is turned on with `SRT_DEBUG`, a warning names both paths.

*Hard links.* A hard link is a second name for the file itself. On Linux, a file outside the allowed write paths can be written if a hard link to it already exists inside one of them, although a sandboxed command cannot create such a link. On macOS, srt promises nothing for such a file.